**Q: How do I define my own specialist helper in Claude Code that works separately from the main conversation?**

That helper is called a subagent, and you define it with a Markdown file in `.claude/agents/`. The file needs `name` and `description` frontmatter:

```markdown
---
name: reviewer
description: Reviews code changes
---
```

Each such file defines a subagent with its own system prompt, its own tool access and, optionally, its own model. When you or Claude invoke it, the subagent runs in its own context window. That separation makes subagents useful for parallel work or isolated tasks, such as a review that runs apart from your main session.